**Getting an independent review of a diff in Claude Code**

One way to check Claude's work is to have it examined by a reviewer other than its author. Claude Code offers this in the terminal by handing the diff to a new subagent with no view of the conversation in which the code was produced. Type `/code-review` to start that review. It stands alongside prompt instructions, `/goal` and `Stop` hooks as one of the options for checking work.